A chat interface built on Claude Managed Agents (beta) may want to preview an agent's message live, yet the default event stream carries no preview events. They must be requested when opening `GET /v1/sessions/{session_id}/events/stream` (StreamEvents). After opting in, the server-sent events (SSE) stream gains `event_start` and `event_delta` events. The opt-in is an optional parameter: `event_deltas[]=agent.message` for messages, or `event_deltas[]=agent.thinking` for thinking.